**Q: Did it take Clay's customers a long time to warm to Claude? I assumed sales teams would stick with their existing models for a year or so.**

No, uptake was fast. According to Anthropic's case study on Clay, the sales outreach platform for RevOps and growth teams, Claude 3 Haiku became a top-choice model for Clay customers within weeks of Claude being added to the platform. The case study names three jobs those customers used it for: identifying leads, enriching data and generating highly personalized sales messaging. Clay lets its users choose the model they prefer, so this standing reflected what customers selected for themselves.